**We use customer-owned storage with the Claude API, and I suspect our webhook receiver missed something last week. Which bucket fields tell me whether to worry?**

Two fields matter. List your buckets and examine every one that Anthropic's daily check covers:

* `status.healthy` says whether the bucket passed the latest check that reached a result. If it's `false`, follow the same steps as for a received storage event: tell your Anthropic account team at once, work through the guidance for a bucket that stops working, and get the bucket again about a day after `status.last_checked_at`.
* `status.last_checked_at` says when that check ran. If it's more than 2 days old, tell your Anthropic account team.

This is the catch-up check for storage events on organization webhooks, which are in beta. Before it, confirm that the endpoint's `state` is `enabled`.